Not everything the Claude for Manufacturing plugin learns about a plant needs secret handling. Export paths, shift boundaries, vocabulary, the capability profile, templates, standards and clauses count as preferences, so the readable config profile holds them. One cost figure also stays apart from the sensitive commercial rates, because the ERP supplies it and many people inside the company can already see it there. That figure is standard cost.